List API Keys and List Workspaces are the endpoints that supply IDs for filtering Claude Platform's legacy usage report. List API Keys returns the organization's API key IDs, which go in `api_key_ids[]`. List Workspaces returns workspace IDs, which go in `workspace_ids[]`; those IDs can also be found in the Claude Console. Both filters are query parameters of `/v1/organizations/usage_report/messages`, the usage endpoint of the legacy Usage and Cost API for Claude Console organizations.